More than 52 million legal records, written as "52+ million" and described as verified, is the headline figure on one plugin's page in the Claude marketplace. According to that page, the records come directly from official authorities. The plugin making this claim is Lawstronaut, which links Claude to the Lawstronaut MCP, a Model Context Protocol server for legal data.